**Five LSEG tools in sequence for a carry trade**

Five tool calls feed one FX carry report in the LSEG Financial Analytics Plugin. `fx_spot_price` comes first for the spot rate, then `fx_forward_price` for the forward at the target tenor. `fx_forward_curve` follows to map the full carry curve, `fx_vol_surface` covers volatility risk, and `tscc_historical_pricing_summaries` supplies historical spot context. With an opening step that gathers input from the user and a closing step that synthesizes the report, the sequence makes up the seven-step workflow of the `/analyze-fx-carry` command.